# How to check effort levels and context management strategies with the Anthropic Terraform provider

The `anthropic_models` data source in the Anthropic Terraform provider (`anthropics/anthropic`, public beta) reports, for each model in its `items` list, which effort levels and which context management strategies the model supports. All of the values below are read-only.

**Step 1: Open the effort object.** Effort (`reasoning_effort`) support is described by `items.capabilities.effort`. The object has a `supported` Boolean for the capability and five nested attributes, one for each level: `low`, `medium`, `high`, `xhigh` and `max`.

**Step 2: Read the level you plan to use.** A level is a nested object, and its answer is in its own `supported` Boolean:

```
items.capabilities.effort.low.supported
items.capabilities.effort.medium.supported
items.capabilities.effort.high.supported
items.capabilities.effort.xhigh.supported
items.capabilities.effort.max.supported
```

To learn whether a model supports the max effort level, read the last path in that list.

**Step 3: Open the context management object.** `items.capabilities.context_management` follows the same pattern. It has a `supported` Boolean and three nested strategy attributes, named `clear_thinking_20251015`, `clear_tool_uses_20250919` and `compact_20260112`.

**Step 4: Read the strategy you plan to use.** Every strategy is also an object with a `supported` Boolean of its own:

```
items.capabilities.context_management.clear_thinking_20251015.supported
items.capabilities.context_management.clear_tool_uses_20250919.supported
items.capabilities.context_management.compact_20260112.supported
```

The digits at the end of each strategy name are part of the attribute name, so they must be written out in full. A path that stops at `compact_20260112` or at `xhigh` points to an object, and `.supported` has to be added to reach the Boolean.